**Q: Can one MCP server codebase run both locally and over HTTP? How would it know which mode to use?**

It can. The example server in the Node/TypeScript MCP guide of Anthropic's mcp-builder skill (anthropics/skills, for projects already on v1 of `@modelcontextprotocol/sdk`) reads the `TRANSPORT` environment variable. The default is `stdio`, for local use. When the value equals `http`, it calls `runHTTP`, which serves streamable HTTP for remote use. Any other value falls through to `runStdio`. In HTTP mode the port comes from `PORT` and defaults to 3000, via `parseInt(process.env.PORT || '3000')`.

```typescript
const transport = process.env.TRANSPORT || 'stdio';
if (transport === 'http') {
  runHTTP().catch(error => {
    console.error("Server error:", error);
    process.exit(1);
  });
} else {
  runStdio().catch(error => {
    console.error("Server error:", error);
    process.exit(1);
  });
}
```